**Q: What is the Reports feature in Aura Intelligence's platform, and who is it for?**

Reports lets clients of Aura Intelligence, a workforce analytics company that uses Claude in Amazon Bedrock, create a personalized data set and receive it on a personalized schedule. It helps them analyze portfolio companies and industry trends. In Anthropic's case study, Aura technical leader Setareh Lotfi described two audiences: "Private equity funds have a very different use case than a hedge fund. Whether you're a private equity fund closely monitoring a small set of companies, or a hedge fund looking for macro industry trends, our new Reports feature will keep you updated."